**Q: Walk me through per-customer attribution on the Claude API from start to finish. Python, please.**

There are three steps. First, register the customer with one `POST /v1/user_profiles` call. Second, save the returned `uprof_` ID on your own customer record; the call isn't idempotent, so don't repeat it to look an ID up. Third, send the ID in the `anthropic-user-profile-id` header on every request for that customer, which the Python SDK exposes as `user_profile_id`.

```python
# once, when the customer signs up
profile = client.user_profiles.create(
    name="Harbor Books",
    external_user_details={"reference_id": "acct-77"},
)
# store profile.id on your customer record

# on every request for that customer
message = client.messages.create(
    model="claude-opus-5-6",
    max_tokens=16000,
    messages=[{"role": "user", "content": "Hello"}],
    user_profile_id=profile.id,
)
```

Creating profiles takes a Developer API key or a `workspace:developer` token, not an Admin API key.